A landscaping supplier's bulk job for writing plant care labels worked so well that its author is publishing it as a starter template. Her README has a heading, "When to pick something else," and so far it lists only apps whose users wait for a live reply.

The template submits its work to the Message Batches API, Claude Platform's way of processing many Messages requests asynchronously at half the standard price. Two more entries belong under her heading. The `/v1/messages/batches` endpoint is not eligible for zero data retention (ZDR), and it is not HIPAA eligible. Anyone whose workload requires either one should not build it on batch processing.

She can add the retention figure beside those entries: request and response data is stored for up to 29 days after a batch is created. Her own care labels require neither status, so her job stays as it is.